**Decision guide: reading the srt profile grant report on Windows**

Anthropic Sandbox Runtime (`srt`), in its Windows alpha, offers a grant that lets sandboxed commands read parts of a user's profile while denying exclusions such as credential stores. Real profiles contain objects the user may not change, including directories the user does not own (the Windows Installer cache is one) and directories locked down until even their owner is denied reading. The grant works around these, and none makes it fail or leaves it incomplete. It reports the outcome in its result, on the command line, and in `srt-win profile status` or `getWindowsProfileReadStatus()`.

**Was the object meant to be readable?** If its access list cannot be written, it is `notGranted` and remains unreadable. For a directory whose children are granted one by one, everything beneath goes ungranted too.

**Was it an exclusion whose deny could not be written?**
- It is `selfClosed` when its own access list gives the sandbox account no read, either on the object or in what a directory hands down. Objects already inside were not checked, because an excluded store is not walked, and one may carry its own allow.
- It is `unverifiable` when it could not be examined. The item's `cause` gives the reason, and `callerReads` tells whether the user can read the content. An item the user can read without seeing its access list is treated as readable to sandboxed commands and listed with the `unprotected` ones. The warning is `profile_exclusion_unverifiable`, and a session starts either way.

**Did an earlier run grant it?** A path that has left the grant, is not on the exclusion list and still carries an unremovable allow is `staleAllow`. That entry keeps it readable, and the warning is `profile_stale_allow`.